**Hand-rolled argument parsing breaks after an upgrade**

Lights in a smart-home app stopped responding to some voice commands once the backend left Claude Sonnet 4 for Claude Sonnet 5.6. The code slices the room name out of Claude's raw tool call text with a regular expression and compares it to a device list.

Tool call arguments can be escaped differently on Claude Sonnet 5.6 than on Claude Sonnet 4.5, Claude Sonnet 4 or Claude Haiku 4.5, so they should be read with a standard JSON parser. Coming from Claude Sonnet 4 specifically, string values also keep their trailing newlines, which can defeat an exact match. In Python:

```python
import json

raw = '{"room": "caf\\u00e9 corner\\n"}'
args = json.loads(raw)
room = args["room"].rstrip("\n")
print(room == "café corner")  # True
```

The parser resolves the escapes, and the trim handles the newline where the app needs an exact comparison.